A museum's web developer builds a visitor assistant that answers things like one building's opening year, and he wonders whether an expensive planner with cheap helpers would cut the cost. That design is the orchestrator pattern in Claude Managed Agents (beta API): a frontier model plans and synthesizes, and cheap workers do the token-heavy reading in parallel threads. It does not pay off on narrow questions. The benefit comes from moving reading to the worker rate, and a narrow question has too little reading to move, while each worker thread still pays a fixed setup overhead. The pattern fits broad jobs, such as verifying twenty facts against authoritative sources, which pulls hundreds of thousands of tokens of web pages through a model. His single-fact lookups are the wrong workload for the split.